Some of a plant's products are counted singly and others by the box of twelve. A scheduling clerk wants one total for the day to compare with the plan and finds two numbers instead.

That is deliberate in the pulse day record, the daily per-site row of the claude-for-manufacturing plugin. `planned_qty` and `actual_qty` (good output) are objects that map each unit to a number, and they are never summed across units:

```yaml
planned_qty: { each: 1530, box12: 520 }
actual_qty: { each: 1502, box12: 509 }
output_provisional: true
```

The clerk compares `each` with `each` and `box12` with `box12`. If the planning export is missing, `planned_qty` is null; if the production export is missing, `actual_qty` is null. The required `output_provisional` flag is true when any match behind these totals rests on a normalization nobody has approved, as in this example.